**Network prerequisites for an MCP tunnel host**

The network prerequisites for a Docker Compose host running MCP tunnels on Claude Platform (research preview) name two outbound destinations: `api.anthropic.com` on port 443 over TCP, and the tunnel edge on port 7844 over both TCP and UDP. The host also needs at least one MCP server that is running and reachable at an address listed under `routes` in the proxy configuration, a map from subdomain to upstream URL:

```yaml
routes:
  echo: http://hello-mcp:9000
```